**"Anthropic could not assume the verify role": the first check**

This **Test setup** failure in the Claude Console can affect Amazon S3 customer-owned storage for Enterprise Frontier Safeguards (EFS, in beta). If the roles don't have fixed names, or the bucket passed before, check that AWS setup completed with the **Connect storage** dialog's file or values. Check that the AWS account ID and region you entered match your deployment; to change either, delete the storage destination and connect a new one. A file copied from elsewhere can create role names the test can't find. If you used one, replace the storage destination, with a new bucket name and the dialog's file.